**Group by** is a control on the Claude Console's **Usage** page (`platform.claude.com/spending/api-usage`). Setting it to **Agent** breaks token usage down by agent, which is how you compare agents built on Claude Managed Agents (beta). Session usage is part of the organization's totals on that page, and it is likewise counted in the totals on the Console's **Cost** page (`platform.claude.com/spending/cost`).